`RequestID` on `*anthropic.Error` holds the request ID that the Anthropic Go SDK takes from the response headers of a failed Claude API call. It is useful when troubleshooting with Anthropic support. For an error status, the string from `err.Error()` also contains the status code and any request ID, so logging the error text captures both.

```go
var apierr *anthropic.Error
if errors.As(err, &apierr) {
	println("Request ID:", apierr.RequestID)
}
```